# Troubleshooting: Claude Code messages in an Enterprise Admin Console organization

These entries cover messages that developers see when their organization manages Claude Code in the terminal and in VS Code from the Enterprise Admin Console.

### `The organization's settings won't apply on this computer`
**Cause:** Claude Code managed settings exist on the computer itself, so the computer ignores the console.
**Next step:** The developer passes the message on to the administrator.

### Select login method
**Fix:** Choose **Your organization** if the list offers it. Otherwise choose **Claude account with subscription**. Either way, select the organization in the browser again.

### `Could not load AWS credentials`
**Cause:** The developer has no working credentials for the organization's cloud provider. The same message exists for Google Cloud and for Azure.

### `ask your administrator to add the address ending in /gateway-sign-in/callback`
**When it appears:** Claude Code shows this hint while the developer signs in with the browser, in organizations that use a gateway, an Amazon Bedrock proxy, in-app Workforce Identity sign-in, or browser sign-in in place of the `broker` flow.
**Fix:** Check whether the sign-in page says that the redirect address isn't registered. If it does, the administrator registers the redirect URI for the terminal. Where the sign-in flow is `broker`, the administrator adds the redirect URI for browser sign-in.

### `Your organization blocks MCP servers that run on this computer`
**Cause:** The console setting **Allow local MCP servers** is off. Two other messages share this cause. In `/mcp`, the developer may see `limited by your admin`, and `claude mcp add` refuses a local server with `not allowed by enterprise policy`.